**A stop that reports success but leaves the sandbox running**

OpenShell 0.1.2 reports success when asked to stop a sandbox whose main process was killed by its agent, yet the sandbox goes on running. A kill switch that relied on that answer would leave the sandbox alive. The openshell-policy reference in the anthropics/claude-quickstarts repository, which runs Claude Managed Agents sessions in NVIDIA OpenShell sandboxes, handles the case by deleting such a sandbox instead of stopping it. This deletion is part of the `agentpolicy stop` command.